A film festival's scheduling tool talks to Claude through infrastructure that two engineers set up in different years. One install generated its own signing root; for the other, the festival handed over a root and its private key. Both expire in 100 days, and the team lead wants a single due date on the ticket.

A Claude Enterprise MCP tunnel has two different deadlines for replacing its certificate authority (CA), depending on what was supplied:

* **You supplied a CA and its key:** finish more than 90 days before the CA expires.
* **Every other case:** finish before the expiry date itself.

With 100 days left, the festival-supplied CA leaves under ten days to complete the work, while the generated one has more slack. The deadline applies to finishing, not starting. The tunnel stack doesn't renew either CA, and requests fail once a CA expires.